An engineering manager is reviewing a proposal to have Claude read a whole file again for every small piece of it, just to write a short description of each piece. Resending the same files hundreds of times sounds expensive to her, and she wants a real figure.

The technique is Contextual Embeddings, and prompt caching, which stores the full document so later requests read it from cache, makes it practical. The Claude Cookbook contextual retrieval guide (published September 13, 2024) reported one complete run. Contextualizing 737 chunks from 9 codebases read 61.83% of all input tokens from the cache, about 2.27 million tokens. The guide estimated the input cost at about $2.85 with caching, against about $9.20 without it, a 69% saving.

Those figures describe that dataset. Her own hit rate will depend on how many chunks each of her documents contains.